Dev is writing the part of a podcast-recording service that renews a host's Zoom access. The renewal response contains two credentials, and he is tempted to store only the one he needs for the next request.

The Zoom plugin's OAuth token lifecycle guide, in Anthropic's knowledge-work-plugins repository, marks saving only the access token as wrong. After a refresh, an app must save both the new `access_token` (which authenticates API requests) and the new `refresh_token` (which obtains later access tokens):

```javascript
const { access_token, refresh_token } = await refresh();
await saveTokens({ access_token, refresh_token });
```

The reason is rotation. Zoom returns a new refresh token on every refresh, and the old one becomes invalid. If Dev keeps the old one, the guide says the next refresh will fail with error 4735, "Invalid refresh token".